**Case study: one adoption report, two business units**

After an acquisition, a software company had two groups using Claude Code. The platform group used it on the Claude API through the company's Claude Console organization. The acquired studio signed in with claude.ai Team plan subscriptions. Leadership asked which teams benefited most and whether wider use was justified.

**The platform group.** The Claude Code Analytics API fit this group directly. Its daily metrics support adoption monitoring, which identifies the teams and users gaining the most from Claude Code, and they provide concrete figures for justifying expansion. The analyst built an executive dashboard on development velocity, charted individual and team productivity over several months, and exported the metrics for a comparison with Copilot and Cursor.

**The studio.** None of its developers appeared in those results. Usage under a subscription sign-in, whether Pro, Max, Team or Enterprise, is attributed to the claude.ai organization, and the Claude Code Analytics API tracks only Claude Code usage on the Claude API. The analyst first considered the Claude Enterprise Analytics API and ruled it out, because it reports on Claude Enterprise organizations and is not offered on other plans. A Team plan organization can instead use the Analytics dashboard in claude.ai or OpenTelemetry export, and the studio chose the dashboard.

**Follow-up questions.** Two later requests fell outside the Claude Code Analytics API, whose focus is understanding and optimizing a team's development workflow. A request for token usage and cost across the organization went to the Usage and Cost Analytics API. A request for audit and activity data went to the Compliance API.